Testing a travel-booking connector, a developer clicks **Continue with Claude**, then tries **Use a different login**, and lands on the same screen both times. These are the two options in the dialog box of sign-up from your connector, part of signing in with Claude (a Beta Service). Three causes are worth checking, in this order.

First, the browser may be logged in to the booking product, in which case the server might skip to its permission screen for both options. Logging out and retrying settles that.

Second, the authorization URL may carry its own `idp_hint` value. Claude then doesn't add `idp_hint=claude`, and the developer should tell Anthropic support that the URL has its own value.

Third, the server may not read the parameter at all, so the code that handles `idp_hint` needs review.